**Fetching one skill and deleting one skill in the Claude beta Skills API: same URL, different verb?**

That's right. Both operations address the skill through `/v1/skills/{skill_id}`, where `{skill_id}` is replaced by the identifier of the skill you want. A GET request to that path is Get Skill and retrieves the skill. A DELETE request to the same path is Delete Skill and removes it.

```
GET     /v1/skills/{skill_id}   Get Skill
DELETE  /v1/skills/{skill_id}   Delete Skill
```

These two endpoints of the Claude API's beta Skills API differ from the collection path `/v1/skills`, which carries no identifier and is used for creating and listing skills.